A chip maker guarding sensitive intellectual property, a trading firm running a proprietary strategy, and a national agency that needs sovereign infrastructure for cyber defense have something in common, according to Anthropic: each could benefit from running Claude on critical workloads in its own data center. Anthropic listed these examples when presenting its on-premises offering, Claude via AWS AI Factories.